`/auto-mode-setup`, the Claude Code command that drafts configuration for the auto mode classifier, ends with a cleanup offer. After saving the draft you accepted, Claude Code offers to remove certain `permissions.allow` rules from `~/.claude/settings.json`. Two kinds qualify: rules that auto mode ignores, such as `Bash(*)`, and rules that auto-approve destructive commands.